For a weekend prototype of a hiking trail description generator, a solo developer wants the least possible setup on Google Cloud. Must she create a workspace first, or can she skip that line in Terraform?

On Claude Models on Google Cloud (Anthropic managed), the Anthropic Terraform provider needs three arguments, and `workspace_id` is one of them:

```hcl
provider "anthropic" {
  platform             = "google_cloud"
  google_cloud_project = "my-project-id"
  workspace_id         = "wrkspc_01AbCdEf23GhIj"
}
```

The line stays, but she does not need a new workspace. She can enter the ID of the Default Workspace. If the prototype later deserves its own space, she has two routes: create a workspace in the Claude Console, or apply an `anthropic_workspace` resource in a separate configuration and copy the resulting ID into this block. Applying `anthropic_workspace` on this platform requires the `roles/claude.admin` role.